The ElevenLabs plugin for Claude, which connects Claude to an ElevenLabs workspace for managing ElevenAgents voice agents, lists tools for procedures, MCP servers and phone numbers. Its Claude marketplace page gives these names:

```
agents_create_procedure
agents_compile_procedures
agents_create_mcp_server
agents_delete_mcp_server
agents_delete_phone_number
```

The first two concern procedures, the next two concern MCP servers and the last concerns phone numbers.